A geographic prefix that works with an application's current model on Amazon Bedrock is not guaranteed to work with Claude Sonnet 5.6. Anyone whose workload has to remain in one geography needs the prefix for that geography and should confirm ahead of migrating that Claude Sonnet 5.6 takes it. The alternative gives AWS freedom to send requests anywhere in the world, which is the effect of the `global` prefix in `global.anthropic.claude-sonnet-5-6`.